**Hi all! Watching a session on our Python worker right now, and the MCP tool it called has been quiet for three minutes. Should I keep waiting, or will it just hang forever?**

It won't hang forever. On a Python self-hosted worker for Claude Managed Agents (beta), a hung call to a wrapped MCP server runs into the worker's tool call limit if the MCP client sets no timeout. That limit is reached after 325 seconds, which is five minutes and 25 seconds, and the call becomes an error tool result only then. At three minutes you are still inside that window, so seeing no error yet is expected. Giving the MCP client its own timeout means future hangs don't have to rely on the worker's limit.